# How to give `/loop` your own default instructions in Claude Code

In Claude Code, typing `/loop` with no prompt repeats a default prompt during the open session. A `loop.md` file lets you write that default yourself, in place of the built-in maintenance prompt.

**1. Pick a location.** Use `.claude/loop.md` for one project, or `~/.claude/loop.md` for every project that doesn't define its own. The project file takes precedence if both are present. With no file in either place, `/loop` falls back to the built-in prompt.

**2. Write plain Markdown.**

```markdown
Check the `release/next` PR. If CI is red, pull the failing job log,
diagnose, and push a minimal fix. If new review comments have arrived,
address each one and resolve the thread. If everything is green and
quiet, say so in one line.
```

Stay concise, because anything past 25,000 bytes is truncated.

**3. Start the loop without a prompt.** Type `/loop`. A command such as `/loop check the deploy` supplies its own prompt, so Claude Code ignores the file for it.

**4. Refine it while it runs.** Changes to the file apply from the next iteration.

**5. Schedule other work separately.** The file defines a single prompt and cannot list several tasks. Add more with `/loop <prompt>`, or ask Claude directly to schedule one. When you ask for a clock time, check where Claude Code is running: session tasks follow the time zone of that machine or container, so the cron expression `0 9 * * *` means 9am there.